"Morgan Stanley works with Claude to investigate financial differences and help fund administration" is an Anthropic article in the Enterprise category, dated December 18, 2026. It reported that Morgan Stanley worked with Anthropic to create AI agents that trace information and investigate exceptions. According to the article, the agents give the firm's finance and fund specialists more time for work that requires their judgment. The piece covers two businesses: Morgan Stanley's finance function and Morgan Stanley Fund Services.